**`Ctrl+Y` in agent view's input (Claude Code v2.1.323)**

`Ctrl+Y` restores cleared text in the input of agent view, the Claude Code screen opened with `claude agents` for managing background sessions. That input sits at the bottom of the screen and is where you describe a new task to dispatch. The shortcut arrived in Claude Code v2.1.323, so older versions may not respond to it the same way. Because agent view is in research preview, its shortcuts may change as the feature evolves.